**What do I have to pass to look up an existing RBAC group with the Anthropic Terraform provider?**

Only the group's ID. The `anthropic_rbac_group` data source has a single required argument, `rbac_group_id`, a String that holds the ID of the RBAC (role-based access control) Group you want to read. Every other attribute in its schema is read-only.

```hcl
data "anthropic_rbac_group" "example" {
  rbac_group_id = var.rbac_group_id
}
```

The provider's official source address is `anthropics/anthropic`, and `terraform init` installs it from the Terraform Registry for any configuration that uses `source = "anthropics/anthropic"`. The provider is in public beta, and Anthropic warns that breaking changes may require updates to your configuration as development continues.